Standard prompt caching on the Claude API, used without speculative cache warming, follows three steps. The user types a question, the user submits it, and the API then loads the context into the cache and generates the response. Loading and generating both happen in the one request sent after submission. The Claude Cookbook recipe on speculative prompt caching (May 15, 2025) uses this sequence as its baseline and simulates the typing phase with a 3-second pause during which nothing is sent to the API.